A travel-booking startup uses Microsoft Foundry (hosted on Azure) and is choosing a Claude model for its trip planner. Planning chats run for days, and the developers want to boil one down each time the traveler confirms an itinerary.

On-demand compaction handles that timing, because the application decides when Claude summarizes. It sends `"compaction": {"type": "summarize"}` with the beta header `compact-2026-09-04` and continues from the signed summary block that comes back.

The model choice has to come from a short list. On Foundry hosted on Azure, on-demand compaction is in beta through the Messages API for seven models:

1. Claude Opus 5.5
2. Claude Opus 5
3. Claude Opus 4.8
4. Claude Sonnet 5.6
5. Claude Sonnet 5.5
6. Claude Sonnet 5
7. Claude Haiku 5.5

Picking Claude Sonnet 5.5 or Claude Haiku 5.5, for example, keeps the trip planner within that list.